**Is there a way to look up flights without leaving my Claude conversation? I've only just started using it.**

Yes. The Claude marketplace lists a connector from Kiwi.com for exactly this purpose. Its tagline is "Search flights in Claude", and the listing says that it "brings flight search directly into Claude." The listing has an "Add to Claude" link for adding it. On compatibility, the Kiwi.com listing names two places where the connector works: Claude and Claude Desktop. So whether someone chats in Claude or runs Claude Desktop, the Kiwi.com connector is described as making flight search available there.